**Getting back a draft cleared by mistake in Claude Code**

Clearing a half-written prompt with Ctrl+C in Claude Code stopped being final on October 2, 2026, when version 2.1.288 added recovery for it. The draft could be restored together with any text or images that had been pasted into it. The way to do so is to press Up while the prompt is empty.